**Q: What can I do with skills from the Anthropic TypeScript SDK? Looking for a quick rundown of the calls.**

Four methods sit directly on `client.skills`, all working under /v1/skills: create, retrieve, list and delete.

```
client.skills.create({ ...params }) -> Skill                    // POST /v1/skills
client.skills.retrieve(skillID, { ...params }) -> Skill         // GET /v1/skills/{skill_id}
client.skills.list({ ...params }) -> SkillsPageCursor           // GET /v1/skills
client.skills.delete(skillID, { ...params }) -> DeletedSkill    // DELETE /v1/skills/{skill_id}
```

Creating and retrieving both return a `Skill`. Listing returns a `SkillsPageCursor`, and deleting returns a `DeletedSkill`. The two calls that target one existing skill, `retrieve` and `delete`, take its ID as the first argument, while `create` and `list` take only the parameters object.